Adjusting `temperature` is not an available way to improve summaries on current Claude models, because sampling parameters of that kind are not supported there, as the Claude Cookbook summarization guide (published August 7, 2024) notes. Its Python examples, which call `claude-sonnet-5-5` and `claude-haiku-5-5` through `client.messages.create`, leave it out. The parameter that the guide does list for tuning during iterative improvement is `max_tokens`, set to 8192 in this call:

```python
response = client.messages.create(
    model="claude-sonnet-5-5",
    max_tokens=8192,
    messages=[{"role": "user", "content": prompt}],
)
```